One page at the front of a private equity investment committee memo has to hold the top 3 risks with their mitigants, the recommendation and headline returns, and a description of the company along with the deal rationale and key terms. In the memo format of the ic-memo skill, found in Anthropic's anthropics/financial-services GitHub repository, that opening page is the Executive Summary.